Decision & Notification, Subskill 2 of the Prior Authorization Review Skill in Anthropic's Claude for Healthcare plugin, produces two output files:

```
waypoints/decision.json
outputs/notification_letter.txt
```

The first is the final decision record for the prior authorization request. The second is the provider notification, the letter addressed to the healthcare provider. The decision is finalized only after a payer professional confirms, rejects, or overrides the AI recommendation.